A memory folder allows Claude to write context to files and later read them as needed. Anthropic's April 2026 agent harness article listed it among the simple ways for Claude to choose what content to persist, and said Anthropic had seen it used for agentic search. On the BrowseComp-Plus benchmark, Anthropic reported, giving Sonnet 4.5 a memory folder lifted accuracy from 60.4% to 67.2%.